**One local MCP server plus all unblocked remote servers in Claude Code**

Suppose developers need a single local MCP server started with `node /opt/example/mcp-server.js`, and they should also keep connecting to any remote MCP server that isn't blocked. An administrator who has switched off **Allow local MCP servers** in the Enterprise Admin Console gets that result from the following JSON on the **Claude Code** page:

```json
{
  "allowManagedMcpServersOnly": true,
  "allowedMcpServers": [
    { "serverCommand": ["node", "/opt/example/mcp-server.js"] },
    { "serverUrl": "*" }
  ]
}
```

To confirm the change, a developer who has the server begins a fresh Claude Code session and looks for it under `/mcp`. The settings doing the work are `allowedMcpServers` and `allowManagedMcpServersOnly`.